# Porting an allow-to-block switch from Python to other Anthropic SDKs

The Claude Tag API (beta, available to Claude Enterprise organizations only) manages a Bundle's domain entries. Each entry has a `match` object that selects requests and an `action` that allows or blocks them. This guide helps a team that has a working Python call and needs the same update in another language.

The Python original converts an allow entry into a block entry that covers every request to the entry's hosts. It needs an Enterprise Admin API key.

```python
client = anthropic.Anthropic()

domain = client.beta.organization.claude_tag.bundles.domains.update(
    "apr_01Tk7mWb4XcQ9dF2yLs8Vn3e",
    bundle_id="capp_011CZkZjLP1cWxj5EtMmdgbq",
    match={"ports": None, "methods": None, "path_patterns": None},
    action={"type": "block"},
)

print(domain.action.type)
```

The printed value is the action type of the entry after the update.

**What the port must preserve.** An update normally accepts `match`, `action`, or both, and omitted fields, even those nested in `match`, stay as stored. That is why the call above doesn't repeat the hosts. A change between allow and block has an extra requirement: all three of `ports`, `methods`, and `path_patterns` must travel with the new `action`. If the port drops any of them, the API answers `400` without an error code.

**Names that differ by language.**

| API field | C#, Go | Java, PHP | Ruby | Rust |
| --- | --- | --- | --- | --- |
| `match` | `Match` | same | same | `request_match` |
| `action` | `Action` | same | same | same |
| `ports` | `Ports` | same | same | same |
| `methods` | `Methods` | same | `http_methods` | same |
| `path_patterns` | `PathPatterns` | `pathPatterns` | same | same |

Ruby's `http_methods` and Rust's `request_match` are the two renames that change more than capitalization and underscores, so check those first.